**How does a claude-for-legal worker-classification run end? I heard it closes with a set of options and the lawyer chooses among them.**

That's right. The `worker-classification` skill in Anthropic's claude-for-legal employment-legal plugin tells Claude to end with the next-steps decision tree defined in the `## Outputs` section of the plugin's CLAUDE.md configuration file. The tree has five default branches: draft the X, escalate, get more facts, watch and wait, and something else. Those defaults are a starting point, not a lock-in, and Claude is told to customize the options to what the skill just produced. In the skill's words, "The tree is the output; the lawyer picks."